US inference for one session of a `claude-opus-5-6` agent takes a two-key `model` dictionary in the Python SDK for Claude Managed Agents (beta). One key requests the geography, and the other restates the model ID, because nothing from the agent's `model` object survives an override. Confirming the result afterward is a matter of reading `session.agent.model.inference_geo`.

```python
us_model = {"id": "claude-opus-5-6", "inference_geo": "us"}
session = client.beta.sessions.create(
    agent={"type": "agent_with_overrides", "id": agent.id, "model": us_model},
    environment_id=environment.id,
)
print(f"Inference geo: {session.agent.model.inference_geo}")
```